**Briefing: Saved logins for Claude's browser tasks**

*What was announced.* On Dec 18, 2026, Anthropic's Claude changelog introduced saved logins for Claude's browser tasks. A browser task here means work that Claude carries out on websites through its cloud browser. The feature lets a user save a login once, after which the cloud browser can sign in to that site on the user's behalf on later visits. The entry was labeled beta and listed for individual accounts.

*How the password is handled.* The browser is the component that enters the saved password. Password fields are hidden from Claude.

*Who could get it.* At the time of the announcement, saved logins were rolling out gradually on three plans, Pro, Max, and Ultra, and the stated region was the US. Because the rollout was gradual, being on one of those plans in the US did not necessarily mean the feature was available on the announcement date.

*Where it works.* Saved logins operate in the cloud browser, which is itself in beta. The platforms named are web, Mac, and iOS, and the feature works in both Claude and Claude Duet. Anthropic pointed readers to the Help Center for further detail.